**Q: How do I take a single workspace off a telemetry destination's list in the Claude API?**

Send a DELETE request to the Remove a Telemetry Destination Workspace endpoint, which is part of the Claude API's beta organization endpoints. It removes one workspace from a destination's workspace list:

```
DELETE /v1/organizations/telemetry_destinations/{destination_id}/workspaces/{workspace_id}
```

Fill in `{destination_id}` with the telemetry destination's ID and `{workspace_id}` with the ID of the workspace to remove. The path is identical to the one used by Add a Telemetry Destination Workspace, so the HTTP method decides what happens: POST adds the workspace to the destination's list, and DELETE removes it from that list.